**Q: What email operations does the Inkbox connector expose? I'm mainly wondering about replies, threads and attachments.**

All three are covered. The Inkbox plugin's Claude marketplace listing names eleven email tools, which group by name like this:

- Sending and responding: `inkbox_email_send`, `inkbox_email_reply`, `inkbox_email_reply_all`, `inkbox_email_forward`
- Individual messages: `inkbox_email_get`, `inkbox_email_delete`, `inkbox_email_flags_update`
- Threads: `inkbox_email_thread_get`, `inkbox_email_thread_delete`
- Attachments: `inkbox_email_attachment_get`, `inkbox_email_attachment_upload`

Reply and reply-all are separate tools, and so are deleting a message and deleting a thread. The assistant reads and sends from its own Inkbox inbox, and the listing says it acts only when you ask it to.